Where an organization is managed decides which admin credential a program needs. If administration happens in Claude Enterprise at `claude.ai`, the program uses an Enterprise Admin API key, limited to what that key's scopes permit. If it happens in the Claude Console at `platform.claude.com`, there are two options with organization-wide reach: a token carrying the `org:admin` scope or a Console Admin API key.